The token exchange response of Workload Identity Federation on Claude Platform, returned by `POST /v1/oauth/token`, is a standard OAuth 2.0 token response (RFC 6749 §5.1) with four fields. `access_token` is the short-lived Anthropic token, a string prefixed `sk-ant-oat01-...`. `token_type` is always `Bearer`. `expires_in` is an integer giving the seconds until expiry. `scope` is the OAuth scope that the matched federation rule grants. The workload then passes the access token in a header:

```http
Authorization: Bearer <token>
```